Nine months into the year, the COO of a staffing agency notices that one division has beaten its target every month while another misses by a little more each time. He asks what such patterns say about the plans themselves.

The variance-analysis skill in Anthropic's finance plugin tracks how variances evolve over the year to identify systematic bias, and it reads five patterns:

- **Consistently favorable:** the budget may be too conservative, known as sandbagging.
- **Consistently unfavorable:** the budget may be too aggressive, or there may be execution issues.
- **Growing unfavorable:** performance is deteriorating or targets are unrealistic.
- **Shrinking variance:** forecast accuracy is improving through the year, which is the normal pattern.
- **Volatile:** the business is unpredictable or the forecasting methodology is poor.

By this reading, the first division may have a too-conservative budget, and the second shows deteriorating performance or unrealistic targets. The skill asks that qualified financial professionals review analyses before reporting.